**Q: I've got a folder of PDFs with useless file names. Is there a way in Python to see the title and author stored inside each file?**

Those details are the PDF's metadata, and Anthropic's `pdf` skill in the anthropics/skills repository reads them with pypdf. After opening a file with `PdfReader`, take `reader.metadata`. The skill's example reads four attributes from it: `title`, `author`, `subject` and `creator`. It stores the metadata object in a variable named `meta` and prints each attribute on its own line:

```python
from pypdf import PdfReader, PdfWriter

reader = PdfReader("document.pdf")
meta = reader.metadata
print(f"Title: {meta.title}")
print(f"Author: {meta.author}")
print(f"Subject: {meta.subject}")
print(f"Creator: {meta.creator}")
```